Keeping planning artifacts beside the code that grows out of them is the reason to put `intent.md` files, which are markdown proto-specs of an idea, in an `intent/` folder of the product's own repo. That is the simplest layout for one product. A monorepo uses a directory for the purpose, and a separate repo just for intent earns its overhead only if the intent reaches across many repositories. Anthropic's AI-native SDLC playbook gives this guidance on where the intent home belongs.